**At work, `/steward` in Claude Code gives me `Bundled skills are disabled by your organization's policy`. Which local setting do I edit?**

This one is resolved in your organization's admin settings, so editing a local file isn't the step to take. When either pull request command in Claude Code, `/ship` or `/steward`, prints that message instead of starting, ask an Owner to turn on **Plugins and skills**. The Owner finds that control at https://claude.ai/admin-settings/skills?tab=policy, so include the link and the exact message text in your request.